An on-call automation agent at a hosting company gains and loses abilities as an incident develops. Fatima, who maintains it, keeps a hand-written ledger of those changes so she can rebuild the current set after old turns are summarized.

Under the Claude API's compact-2026-09-04 beta on the Messages API (`POST /v1/messages`), the summary can carry that ledger. The `compaction` block, a summary that stands in for the messages it summarizes, has an optional `tool_changes` array. It holds the `tool_addition` and `tool_removal` blocks that take the request's `tools` to the tool set in effect when the summarized messages end. Fatima's job is to send the block back unchanged.

Returning `tool_changes` as `null` or `[]` means absent, so a serializer that empties the array discards the changes. The field can also be missing from the start, when those messages held no tool block or the server did not record the changes.